The beta advisor tool, through which an executor model consults a higher-intelligence advisor model, is available in three places: the Claude API, Claude Platform on AWS, and Claude Models on Google Cloud (Anthropic managed). For the first two, support covers a pair of APIs. The Messages API and Claude Managed Agents both offer the advisor, each with beta status, on the Claude API and on Claude Platform on AWS.